To resume quickly, the scheduled job at a news aggregator saves the last page token from its listing of Anthropic's flagged cases and replays it on the following run with a newer date filter. The request fails with a 400 error.

The job uses the Safety Cases API, which is in beta within the Compliance API on Claude Platform. Its `next_page` value works only inside the one list result that produced it. When the filters or the order differ, the API refuses the value with a 400, so `next_page` should not be kept between runs.

What the job should save is the largest `updated_at` it has read. Each run begins a fresh list with that time as `updated_at[gte]`, passes `next_page` as `page` until it returns `null`, and carries no token over to the next run.